**Tokenizers and per-model token counts**

A tokenizer is the part of a model that splits text into tokens, the units Claude API calls are billed in. Claude models do not all use the same tokenizer, so identical text can come to a different number of tokens on different models. When working out what a call costs, read the counts from the `usage` block of the Messages API response for each model, with its `input_tokens` and `output_tokens` values, rather than estimating them from your text.